**MongoDB tasks and the Claude plugin listed for them**

Optimizing a query, managing a collection, exploring data or connecting to a database are all jobs that one Claude marketplace plugin says it handles. The same entry on claude.com also claims help with development work: generating reliable code, implementing best practices and developing advanced features. The plugin that advertises this set of tasks is MongoDB, described in its listing as the official Claude plugin for MongoDB.